# Design Note: Adding a Slack Panel to Our Token Dashboard

**Context.** Our existing dashboard reads from Get Token Usage Over Time, `GET /v1/organizations/analytics/usage_report`. This legacy analytics endpoint returns token usage over a date range in minute, hour or day buckets, with optional breakdowns. We qualify for it because we are on a Claude Enterprise plan, and the dashboard's API key holds the required `read:analytics` scope.

**Goal.** Show how Claude Tag (Claude in Slack) is used in the support team's channels.

**Breakdown.** Without `group_by[]`, each bucket is a single total, which hides what we want to see. The available dimensions are `claude_tag_category`, `claude_tag_user_id`, `context_window`, `inference_geo`, `model`, `product`, `rbac_group_id`, `slack_channel_id` and `speed`. The panel groups by `claude_tag_category` so that each spend category has its own row.

**Category filter.** Claude Tag usage falls into five spend categories: `dm`, `engaged`, `monitoring`, `proactive` and `scheduled`. The panel offers these as checkboxes mapped to `claude_tag_categories[]`. Usage that has no category never matches this filter.

**Channel filter.** `slack_channel_ids[]` limits results to usage originating from the channels we name. Array parameters on this endpoint take at most 100 items each, so the channel picker stops at 100 selections.

**Filters left unset.** We send neither `models[]` nor `products[]`, which default to all models and all product surfaces. We also skip `user_ids[]`, the filter by tagged user ID, since the panel is about channels.

Request for the engaged and proactive view of one channel:

```
GET /v1/organizations/analytics/usage_report?starting_at=2026-04-01T00:00:00Z&group_by[]=claude_tag_category&claude_tag_categories[]=engaged&claude_tag_categories[]=proactive&slack_channel_ids[]=<channel ID>
```